**Doesn't every Claude Desktop project get a folder under Projects, so its files always export?**

Not for newer projects. A project created in Claude Desktop 19.9903.0 or later has only the folders that you choose. A Claude Desktop on third-party (3P) export therefore moves its files only if you chose a folder directly inside the **Projects** folder (by default `~/Claude/Projects`), within the limit of 10,000 files and folders. In Claude Desktop 20.3155.0 or later, files that you add to a project yourself also move, because the app keeps them in such a folder. They look different afterward: on the new device, the project's page lists that folder in the **Folder** row and doesn't list the files under **Files**.